To obtain the setup file for an Amazon S3 bucket and then test that the setup works, a team needs someone who is an Organization Admin in the Claude Console. That person fetches the file and connects the bucket. Both the file and the test come from the dialog named **Connect storage**, which serves customer-owned storage in the Enterprise Frontier Safeguards (EFS) beta.